**Can't find the `example_browser_provider` package anywhere**

*I pasted this line from Anthropic's browser toolset sample and the import fails. What do I install?*

```python
from example_browser_provider import ExampleBrowser  # made-up provider
```

There's nothing to install, because that provider is fictional. In the samples for the browser toolset (beta, Python and TypeScript SDKs), `example_browser_provider` in Python, `example-browser-provider` in TypeScript and the class `ExampleBrowser` are all placeholders. Swap them for the package and driver class of an actual provider, a driver being the component that operates the browser. Browser Use, Browserbase and E2B publish drivers for the browser toolset. Follow your chosen provider's own documentation for setup, then pass its driver instance to the tool runner.